A participant whose setup fails partway through Anthropic's "Agents that remember" workshop can open the setup script and run its commands individually. Re-running it is also designed to be idempotent: an existing `./ant` means the CLI is not downloaded again, the agent and environment are matched by name instead of being duplicated, and only fresh history sessions get added. The script with this behavior is `scripts/bootstrap.sh`.